Three MCP servers, two launched with `node` (`kubernetes` and `github-actions`) and one with `python` (`terraform`), are declared together under a single top-level `mcpServers` object, each with its own `command`, `args` and `env`. That declaration is the `.mcp.json` of the enterprise-devops sample plugin, from the advanced example of plugin-dev's plugin-structure skill for Claude Code in Anthropic's anthropics/claude-plugins-official repository. Its `github-actions` entry reads:

```json
"github-actions": {
  "command": "node",
  "args": ["${CLAUDE_PLUGIN_ROOT}/servers/github-actions-mcp/server.js"],
  "env": {
    "GITHUB_TOKEN": "${GITHUB_TOKEN}",
    "GITHUB_ORG": "${GITHUB_ORG}"
  }
}
```